**Choosing the address for the IDE extension connection**

Claude Code works out by default which host address reaches its IDE extension, and the automatic detection covers WSL-to-Windows routing as well. To supply the address yourself in place of the detected one, set the environment variable `CLAUDE_CODE_IDE_HOST_OVERRIDE` before launching `claude`. Replace the placeholder address below with your own.

```bash
export CLAUDE_CODE_IDE_HOST_OVERRIDE="192.0.2.10"
claude
```